Audio sampled at 16000 Hz in Zoom RTMS has the value 1 and the name `SR_16K`. The highest listed rate, 48000 Hz, is value 3 (`SR_48K`), 32000 Hz is value 2 (`SR_32K`), and the lowest, 8000 Hz, is value 0 (`SR_8K`). The Zoom plugin's `rtms` skill in anthropics/knowledge-work-plugins documents this zero-based list as the `AUDIO_SAMPLE_RATE` enum.